**Threads in a Claude Code project**

Threads are the workers of a Claude Code project, which is in public beta. Each thread is a separate session with its own context window. It does one piece of work and, when it finishes, reports back to the project conversation, the session where Claude coordinates the project. A cloud thread, meaning one that runs as a cloud session, works on its own branch. It opens a pull request when the work calls for one.